**Code review: porting a skill version lookup to Claude Platform on AWS**

The change under review moves a shell script's Get Skill Version call, which fetches one version of a skill, from api.anthropic.com to Claude Platform on AWS. The submitted command:

```bash
curl https://aws-external-anthropic.$AWS_REGION.api.aws/v1/skills/$SKILL_ID/versions/$VERSION \
    -H 'anthropic-version: 2026-10-21' \
    -H "Authorization: Bearer $ANTHROPIC_API_KEY"
```

**Path: approved.** The `/v1/skills/{skill_id}/versions/{version}` suffix is shared by the Claude API, Claude Platform on AWS, Google Cloud (Anthropic managed) and Microsoft Foundry, so keeping it is right. The regional host is also correct.

**Authentication: change requested.** The four platforms differ in authentication as well as base URL, and this bearer header was carried over from the api.anthropic.com call. On AWS the request is signed with SigV4:

```bash
curl https://aws-external-anthropic.$AWS_REGION.api.aws/v1/skills/$SKILL_ID/versions/$VERSION \
    -H 'anthropic-version: 2026-10-21' \
    --aws-sigv4 "aws:amz:$AWS_REGION:aws-external-anthropic" \
    --user "$AWS_ACCESS_KEY_ID:$AWS_SECRET_ACCESS_KEY" \
    -H "x-amz-security-token: $AWS_SESSION_TOKEN" \
    -H "anthropic-workspace-id: $ANTHROPIC_AWS_WORKSPACE_ID"
```

**Headers: note.** The endpoint defines `anthropic-version` and `anthropic-workspace-id` as optional string headers. The corrected AWS command sends both, with the workspace taken from `ANTHROPIC_AWS_WORKSPACE_ID`.

**Error handling: change requested.** The submitted command does nothing with failures. Please have the script read `error.details.error_code` from the response body, since `organization_on_hold` and `claude_code_key_creator_not_member` both come back as HTTP 400 and differ only in that value. Add a fallback branch too, because the general HTTP errors that any method can return also apply to this endpoint.